**Giving the orchestrator both findings and verdicts**

An orchestrating model needs the original finding and the attempt to refute it in order to judge them jointly. Anthropic's orchestration-mode example for the Claude API, a Python SDK agent running `claude-opus-5-6`, therefore returns both from its custom Workflow fan-out tool. It zips subtasks, results and verdicts together and joins the pairs, separated by blank lines, into a single string that becomes the tool result's content. Matching numbers tie each pair together under the headings `[agent N: task]` and `[verify N]`, in this layout:

```text
[agent 1: <task>]
<result>

[verify 1]
<verdict>

[agent 2: <task>]
<result>

[verify 2]
<verdict>
```